A backend developer learns that his messaging server decompresses a payload before checking whether the session is far enough along to accept it. He expects the tool that found this to hand him a fix.

The Early Reachability Audit, stage 2 of the Claude Security plugin's attack-surface-analysis skill, names the kind of problem and the direction of the fix, and stops there. It classifies every state-ordering gap, where input is processed earlier than permitted, by shape: missing guard, parse before check, or out-of-order or repeated acceptance. His case is parse before check: a guard exists, but the body is parsed, decompressed or verified before it runs. Each finding names the smallest change that would fix it, here checking state before parsing. No gates or patches are designed or applied in this stage, so writing the change remains his job.